**HTTP 404 from Get RBAC Role**

A Claude Enterprise organization that requests an RBAC (role-based access control) Role by ID with `GET /v1/organizations/rbac_roles/{rbac_role_id}` may receive HTTP status 404. The call is Get RBAC Role, a beta endpoint of the Claude API that is unavailable outside Claude Enterprise, and it can return general HTTP errors too. Its endpoint-specific code for a 404 appears in the response body under `error.details.error_code`, with the value `rbac_role_not_found`.